**Anthropic SDK for TypeScript: what it does**

The Anthropic SDK for TypeScript is a client library that gives applications access to the Claude API. It is meant for code that runs on the server side, and that code can be written in either TypeScript or plain JavaScript. A backend service in either language installs the library from npm as `@anthropic-ai/sdk` and uses it to send requests to Claude. Despite the name, a JavaScript project does not need a separate library, because this one SDK serves both languages.